Running out of prepaid credits stops a Claude Console organization from calling the Claude API or using the playground until more are added. An organization that would rather not buy credits by hand each time can choose a balance threshold and have the Console make a purchase automatically once the balance falls below it. The feature that makes these automatic purchases is called auto-reload.